**Listing the valid choices when a check fails**

Fixing a rejected plan is easier for Claude when the rejection names the bad item and shows what exists instead. In a PDF form example, a plan that mentions `signature_date` draws the response "Field 'signature_date' not found. Available fields: customer_name, order_total, signature_date_signed". Detail of that kind is the goal of the Agent Skills implementation tip to make validation scripts, the programs that check a plan before it is executed, verbose.